An operations manager read Anthropic's write-up on its always-on agent in the autumn and now wonders whether his notes on approvals and payments are still current.

The post is "Claude Duet safety, privacy, and security." Anthropic first published it on October 23, 2026, when Claude Duet, its agent that works for a user even while they are away, launched in research preview. An update followed on December 10, 2026, by which point Claude Duet was out of research preview. Anthropic had added features since October, such as the ability to take control of Claude Duet's browser, and revised the post to cover them. The December version also reflects how approvals, sign-in and payments worked at the time of the update. The manager should check notes taken from the October version against the updated text.